# Three misreadings of Model Improvement on Claude Free, Pro and Max

Model Improvement is the privacy setting that lets a user on a consumer plan (Claude Free, Pro or Max) allow chats to be used to help improve Claude. The claims below get it wrong.

**"With Model Improvement enabled, my incognito chats are included too."**
They are excluded. An incognito chat is not used to improve Claude, and enabling Model Improvement in the privacy settings does not change that. A separate caveat does exist: if safety classifiers flag a conversation, Anthropic may still use it to advance safety research, enforce policies, detect harmful content, or improve its internal trust and safety models.

**"Allowing my data to be used means it could end up in marketing or with a buyer."**
Data shared to improve Claude goes solely toward making Claude better for everyone. Anthropic rules out four uses of such personal data: contacting people, building profiles about them, trying to sell or market anything to them, and selling the information to any third party.

**"Nothing is done about personal data in what Claude writes."**
The protections for consumer users who allow their data to be used extend to outputs. Anthropic's research in post-training techniques helps keep down how much personal data Claude's outputs include. The stated effect is to help minimize that amount, and Anthropic still recommends being thoughtful about sharing highly sensitive personal details such as passwords or bank account details.